**One of my custom tools renders a report and takes several minutes. The Claude API agent loop just sits there. Is a timeout my only option?**

Timeouts are one lever for slow tools in general, but for a custom tool that takes minutes, the latency lever to reach for is async tools. Before adopting them, check what the renderer does besides produce output. If it has side effects, such as writing or sending the report, or if it has to run in a set order relative to other tools, its output needs to be handled safely. Async tools aren't worth adding for near-instant tools. Run your eval afterward to confirm answer quality held, and time the old and new loops together.